# Pairing session: too big, too long, or in the wrong place?

Two developers are debugging a study assistant that sends textbook chapters to the Claude API on API version `2026-10-21`.

**Mira:** The first failure is a 413. I sent a whole book with its scanned figures.

**Tomas:** Request Too Large comes from an oversized request body or oversized image data, and you may have both. Break the book into chunks and compress or resize the scans. Old conversation turns can be truncated too.

**Mira:** Done. Now I get a 400 that says `prompt is too long`. Isn't that the same complaint?

**Tomas:** It's a separate error. The input is over the model's context window, and that comes back as `invalid_request_error`. A handler that watches only for 413 would miss it.

**Mira:** I cut the chapter further. Still a 400, with a short request.

**Tomas:** Then look at structure. Which message holds the chapter?

**Mira:** An `assistant` message. I put the `document` block there so that it reads like material Claude supplied.

**Tomas:** Version `2026-10-21` refuses a `document` block placed directly in an `assistant` message. Take it out of that turn.

**Mira:** I also let students quote an earlier answer. The app copies the `text` block, `citations` included, into their next message.

**Tomas:** That's the other placement this version rejects: a `text` block with non-empty `citations` in a `user` message returns 400. Drop the citations from the quoted block before it goes into the student's turn.